Claude Opus 5, running on the Claude API with thinking turned off, can write a tool call into its text output. A call written that way has two consequences. First, it never executes, so the action it describes does not happen. Second, it remains in the conversation history, where later turns carry it along. Adaptive thinking at a lower effort level is the recommended fix.